# Decision guide: matching an interest to a track at Code with Claude: Extended Tokyo

Code with Claude: Extended Tokyo, which Anthropic scheduled for 11 June 2026, had a Founder stage, a Builder stage and Workshops. Anthropic billed each track differently, and those descriptions show which interest each one addressed.

**For questions about what to build, the match was the Founder stage.** Anthropic's premise was that "when anyone can build, the founder's edge is knowing what to build and sticking with it." Founders and technical leaders from startups built on Claude were to walk through the bets they made, the road from prototype to first revenue, and the judgement calls they had made.

**For examples of how software got made, the match was the Builder stage.** It promised working demos, real code and the techniques behind each. Anthropic's claim for this track was that shipping real software no longer takes a CS degree or an engineering team. What it takes, in the company's words, is "a problem you understand and the will to solve it."

**For hands-on practice, the match was the Workshops track.** Anthropic described these as the same hands-on sessions that it uses to train its own technical staff, adapted for attendees. The announced content was shipping a first managed agent, giving that agent memory, writing evals (evaluations) "that move the score," composing multi-agent systems, and then putting it all to the test in a live agent battle.